Two engineers at a travel startup keep talking past each other in a design review. One says "the agent" and means the program that is currently running. The other means the packaged thing they ship to a server. Their capacity plan makes no sense until they agree on words.

The Claude Cookbook guide "Hosting your agent" (May 22, 2026) separates these terms for the Claude Agent SDK. A process is one running Python interpreter with the SDK loaded, and it is the part that talks to the Anthropic API. A container is a packaged process plus its filesystem: the agent code, the SDK, Node, and a place for sessions to live. A session, the third term, is one conversation written to disk. The first engineer was describing a process and the second a container, which is what Docker, Modal or Kubernetes hosts.